Viktor's company ships a desktop app with an embedded agent, and the app supplies its own rules at the policy level. He wants a settings screen that previews the merged configuration with those rules included.

In the TypeScript Agent SDK, `resolveSettings()` resolves effective Claude Code settings without spawning the Claude CLI. It is alpha, and its API may change before stabilization. Its `options.managedSettings` field (type `Settings`, default `undefined`) holds policy-tier settings supplied by the embedding host, which here is Viktor's app. The field follows the same rules as `managedSettings` in `Options`.

```typescript
import { readFileSync } from "node:fs";
import { resolveSettings } from "@anthropic-ai/claude-agent-sdk";

const hostPolicy = JSON.parse(readFileSync("host-policy.json", "utf8"));
const { effective } = await resolveSettings({ managedSettings: hostPolicy });
```

One exception applies: `resolveSettings()` doesn't execute a configured `policyHelper`, the admin-configured subprocess. The preview can therefore include settings that a live session drops.